`nasa-spacewalk-interview.wav` is the Deepgram sample recording that the Claude Cookbook's Deepgram notebook (Python, published April 10, 2024) uses by default. It is already assigned to the notebook's audio URL variable, so there is an example to transcribe without hunting for a file:

```python
AUDIO_FILE_URL = "https://static.deepgram.com/examples/nasa-spacewalk-interview.wav"
```

The notebook is not tied to this sample. Any audio file that is hosted on a server and reachable by URL can take its place in the Deepgram transcription and the Claude interview-question step that follows.